Two attempts to move her pet-adoption matching scripts onto the staging sign-in have changed nothing for Carmen. She tried `ant profile activate staging`, then `ANTHROPIC_PROFILE=staging`. Her wrapper script discards error output, which hid the explanation.

Her shell startup file exports `ANTHROPIC_API_KEY`. In the `ant` CLI, that variable or `ANTHROPIC_AUTH_TOKEN` takes precedence over both the active profile and a profile named by `ANTHROPIC_PROFILE`. API requests to Claude use the credential from the environment, and `ant` says so in a note on stderr.

Clearing both variables in the current shell lets the profile's credential apply:

```bash
unset ANTHROPIC_API_KEY ANTHROPIC_AUTH_TOKEN
ant auth status
```

With the latest version of `ant`, passing `--profile staging` also works while the variables are set, as long as no key or token is piped to the command.